In a remote school, a teacher who is most comfortable speaking her own language, and whose pupils read slowly, asks whether text chat will always be the only option. Rising Academies, maker of the Claude-based tools Rori (a math tutor) and Tari (teacher support), described planned innovations for these barriers in Anthropic's case study. Voice interfaces were intended to eliminate reading constraints. Support for indigenous languages and visual classroom analysis, meaning the uploading of photos of classroom activity, were meant to bring expert teaching guidance to remote areas. Product Manager Owen Henkel described one possibility: "The teacher could speak in their native language but receive answers in English." These were future plans at the time, not released features.